**`claude-fable-*` and `claude-mythos-*` model IDs**

`claude-fable-5-2`, `claude-fable-5-1` and `claude-fable-5` are the Agent Platform IDs for Claude Fable 5.2, 5.1 and 5 on Claude Models on Google Cloud (Google managed). `claude-mythos-5-2`, `claude-mythos-5-1` and `claude-mythos-5` are the IDs for Claude Mythos 5.2, 5.1 and 5. Each of the three Mythos models is marked as having limited availability, while the three Fable models carry no such mark.